**Searching the editor finds no Claude Code extension**

A game developer, Lena, presses `Ctrl+Shift+X` in her editor on Linux and searches for "Claude Code". The extension isn't among the results, and she assumes she can't get it.

She can still install the Claude Code VS Code extension from a file. When the extension isn't listed in the editor's search, it is available as a `.vsix` file on Open VSX:

1. Go to https://open-vsx.org/extension/Anthropic/claude-code.
2. Download the `.vsix` file for her platform, which is Linux in her case.
3. Open the Command Palette with `Ctrl+Shift+P` (Windows/Linux) or `Cmd+Shift+P` (Mac).
4. Run **Extensions: Install from VSIX**.

Choosing the download matters in step 2: Lena should take the file for the platform she actually runs.